**`--relogin` and `--no-revoke` (MCP Inspector CLI)**

`--relogin` deletes the target server's stored OAuth state before the Model Context Protocol (MCP) Inspector CLI connects. The flag has a second effect beyond the stored state: if the authorization server advertises a revocation endpoint, the CLI also revokes the grant there. Adding `--no-revoke` skips that revocation. `--relogin` is also what to pair with `--oauth-debug` for tracing a fresh sign-in, since a still-valid stored token causes no OAuth requests.